**Speeding up training on a large spatial dataset**

Two settings are recommended when a large spatial transcriptomics dataset makes scvi-tools training take a long time: increase `batch_size` and reduce `max_epochs`, the number of training epochs. In the DestVI workflow for estimating cell type proportions per spot, `max_epochs` is an argument to `train`, as in this call for the CondSCVI reference model:

```python
sc_model.train(max_epochs=200)
```

This guidance comes from the spatial deconvolution reference of the scvi-tools skill in Anthropic's bio-research plugin, which lists the problem as "Training slow".